Some organizations and conversations in Claude have no side panel, the area next to the conversation that can hold an MCP App view (one rendered instance of the app's UI). Users there can still get a larger view: a `fullscreen` request makes it fill the chat area, provided that Claude offers the mode and the request comes from a click or key press in the view. For this reason, a view should keep its own full-screen button, one whose handler calls `requestDisplayMode` from the MCP Apps SDK with `fullscreen`.